**Multi-agent settings that reset after an advisor swap**

A developer points an agent's advisor, the second model it consults, at a new model and then finds that other multi-agent settings have gone back to their defaults. In Claude Managed Agents (beta), that outcome follows from sending an incomplete `multiagent` block (`Multiagent` in C# and Go) for a type that treats left-out settings as defaults. Avoiding it means copying the whole block from the retrieved agent and editing only the advisor's model. The type that calls for this full resend is `coordinator`.